At a food delivery company, an engineer stopped the stack of a compromised MCP tunnel in Claude Enterprise and is ready to delete its credentials. The worry is leftover automation: a scheduled job, or a deployment tool that could recreate what was just removed.

Before deleting the credentials, handle what can still run. The action depends on the tool:

* **Docker Compose:** Remove the daily renewal, unless you reuse the directory.
* **Argo CD:** Delete the Application if you don't reuse it, because automated sync brings the Deployment back.
* **`kubectl apply`:** Delete the resources in this install's manifests from the cluster.

Whether you reuse files is sometimes decided for you. If the tunnel's banner said "This is a beta tunnel," its Helm values and Docker Compose directory aren't reused, so on Docker Compose the daily renewal is removed.